**Which contract terms does the playbook in Anthropic's commercial-legal plugin actually cover?**

Seven of them. The Playbook positions group in the plugin's practice profile holds the team's substantive contract positions on liability caps, indemnity scope, IP ownership, data protection, termination, auto-renewal and price escalation. For every one of those, the profile also records the fallbacks. The commercial-legal plugin belongs to Anthropic's claude-for-legal repository, and its practice profile is first written by the cold-start interview. To revise a position afterwards, such as a liability cap fallback, you run `/commercial-legal:customize` and pick that group or describe the change.